**An "overloaded" status after moving to a cloud platform**

An invoice-processing service extracts line items with Claude Opus 5.6, sending JSON output schemas that define the shape of each reply. On the Claude API, its handler watched for a 429 with the error code `schema_compilation_rate_limit_exceeded`. After the team moves the workload to Amazon Bedrock, that branch stops firing and HTTP 529 responses appear.

The status code for this condition depends on the platform. An organization has a share of time to compile JSON output schemas on Claude Opus 5.6 and Claude Sonnet 5.6. Using it up yields a 429 on the Claude API, while Amazon Bedrock and Vertex AI return a 529.

On those two platforms, the handler should treat schema compilation as a possible cause of a 529. The remedies are to retry later or send fewer different schemas. The limit is also more likely there even with one schema, so sending more slowly helps.